**Where a bad MCP credential is reported**

To catch a bad token for an MCP (Model Context Protocol) server in Claude Managed Agents, watch the session's events, because the create call will not fail over it. Take an agent that declares a Linear server while the attached vault (Anthropic's managed credential store) holds an invalid credential for that server. The session comes into existence as usual. What tells the application about the MCP auth failure is an event of type `session.error`, which describes the problem.